Last month a landscaper missed a permit deadline because the notice arrived between a newsletter and a shipping alert, and she was reading her mail in the order it came. The inbox-manager skill in Anthropic's Small Business plugin tells Claude to always put the "Needs you" items first in its digest, the short email summary it writes for the owner. The stated reason is that chronological order buries the item that matters.

Within that group, items are ranked by consequence. Each one gives the ask in a single line and says what happens if it waits. The skill's worked example shows the pattern with a license renewal at the top: "USD 340, expires Friday. Needs your signature. Missing it stops three active jobs."